**`getQueueSupervisors`, `assignQueueSupervisors` and `deleteQueueSupervisor`**

Three operations in the Zoom Contact Center API manage the supervisors of a queue. `getQueueSupervisors` lists them and `assignQueueSupervisors` assigns them, both at the queue's `supervisors` path. `deleteQueueSupervisor` unassigns a single supervisor, named by `{userId}`. The paths are relative to the base URL `https://api.zoom.us/v2`.

```
GET    /contact_center/queues/{queueId}/supervisors           getQueueSupervisors
POST   /contact_center/queues/{queueId}/supervisors           assignQueueSupervisors
DELETE /contact_center/queues/{queueId}/supervisors/{userId}  deleteQueueSupervisor
```